A bike-share operator is building a tool that retires old claude.ai projects, and its developer wants to flag in advance the ones likely to be turned down. The tool calls the Compliance API's Delete project endpoint, which Claude Enterprise organizations use with a Compliance Access Key holding `read:compliance_user_data` and `delete:compliance_user_data`.

For projects in the new projects experience, two conditions are worth flagging. One is a session that blocks the delete, such as the session of a thread connected to the project owner's computer. The other is size: a project with more than 5,000 sessions can be refused too. Either refusal arrives as 409 Conflict, and the refused call deletes nothing.

Classic projects return 409 for a different reason, namely chats that are still attached, so the tool should keep the two project types apart.